Ahead of a holiday sale, Mei, who sells ceramics online, has a list that goes beyond products. She wants to set up a discount and confirm it is correct, revise her delivery charges and estimated arrival times, and update how returns work in the areas she ships to.

One skill in the Google Merchant Center by Markifact plugin, which is listed in the Claude marketplace, groups these tasks together: `google-merchant-center-promotions-shipping`. It manages Google Merchant Center promotions, shipping and returns through Markifact. Its uses are promotion setup and checks, shipping rates and delivery times, return policies, and regions. Mei's discount falls under promotion setup and checks, her delivery changes under shipping rates and delivery times, and her returns update under return policies and regions.